**I've spent ages teaching another AI assistant about my work, and I'd hate to start from zero in Claude. Can I bring that over? And could I take it with me if I move again?**

Both directions are supported. Claude has a memory import and export feature for transferring memory between Claude and other AI services. You can import memories from another AI assistant into Claude, and you can export your Claude memory as a backup or to migrate it elsewhere.

Keep in mind that the feature is experimental and still in active development. To see what Claude's memory holds, open Settings > Your Claude and select "Manage" next to Your memory, or Settings > Memory in the older layout.